Console sign-in that succeeds at `http://localhost` can fail at another plain HTTP address of the same self-hosted Claude Managed Agents server. The console, which is the server's browser interface, supports sign-in over plain HTTP only at `localhost` and `127.0.0.1`. Any other address needs HTTPS, and the fix is a proxy that terminates TLS, placed in front of port 8400.